# Three cases in which Anthropic stores prompts and responses

An organization with access to Enterprise Frontier Safeguards (EFS), the beta that offers Zero Data Retention (ZDR) for eligible organizations, can still send traffic that Anthropic stores. Three cases are worth telling apart, because they arise at different levels.

The first case is a whole workspace. With Enterprise Data Controls, the workspace stays on Anthropic-managed storage, and Anthropic keeps encrypted copies of its prompts and responses. That workspace isn't on EFS at all. On Claude Platform, its owners can still add control over their data in two ways: by using a customer-managed key and by turning off Anthropic Human Review.

The second case is a Claude Managed Agents session inside an EFS workspace. Some EFS workspaces can run sessions and others can't. Where they run, sessions fall outside ZDR, because Anthropic stores each session's data, including its prompts and responses.

The third case is a Batch API batch inside an EFS workspace. Some organizations can't use the Batch API there. For those that can, a batch is ineligible for ZDR: Anthropic holds its prompts and responses outside the organization's bucket for up to 29 days. A batch also has no Transcript, the readable copy of a prompt and response, so the organization's team can't review those requests.

For batches, the substitute is the Messages API. Sending each request individually works both for organizations that lack Batch API access in their EFS workspace and for those that have access but want to avoid the storage and review limits.